An aquarium's water-quality agent needs readings from an on-site server, but the proxy container won't stay up. The developer fixes one error only to meet another on the next launch.

Both are quick repairs in MCP tunnels on Claude Platform, a research preview.

The first exit message, `cannot unmarshal !!seq into map[string]string`, means `routes` was written as a YAML list. The proxy expects names mapped to URLs:

```yaml
routes: { name: http://host:port }
```

The second, `open /data/tls.key: permission denied`, comes from file permissions. The key has mode `0600`, and the proxy container runs as non-root, so it can't read the file. Change the mode:

```bash
chmod 644 data/tls.key
```

After editing `config.yaml`, restart the proxy with `docker compose restart mcp-proxy`.